**Mid-conversation system message: lifespan once it is summarized**

A mid-conversation system message is an entry with `role: "system"` placed inside `messages` on the Claude API. It can carry a text instruction, a per-message effort level or a tool change. If the entry sits among the turns that compaction (beta, header `compact-2026-09-04`) replaces with a summary, it is summarized like any other message. From then on its text instruction and its effort level stop applying. You can state an instruction, effort level or tool change again in a new `role: "system"` message. The compaction rules for preserved thinking cover models such as `claude-sonnet-5-5` and `claude-opus-5-6`.